**`Failed to load session` in Claude Desktop**

`Failed to load session` is an error you can meet in the **Code** tab of Claude Desktop, where each conversation is a session. It has three possible causes. The selected folder may not exist anymore. A Git repository may require Git LFS when Git LFS isn't installed. File permissions may be blocking access. To get past it, try choosing another folder or restarting the app.